An independent hotel runs a Claude-based concierge, and its developer already holds a key with the `read:org_audit` scope. He'd rather reuse it to view the cases Anthropic sends than ask an admin for something new.

Whether that works depends on two conditions on Claude Platform. The Safety Cases API, a beta part of the Compliance API, has to be available to the organization, and the organization has to have a parent organization. Where both hold, a `read:org_audit` key can read Safety Cases and Safety Notices, and only those of its own organization.

The hotel has no parent organization, so this key can't read them. Its route is a Console Admin API key that an organization admin creates while the API is available. Were the hotel part of a chain's parent organization, the audit key would still show that one hotel's cases.